**Decision guide: can the Bajaj Finance connector for Claude handle this request?**

The Bajaj Finance connector, which links Claude to a Bajaj Finance account, is read-only. The deciding question for any request is whether it asks for information or for an action taken on the user's behalf.

**Requests for information that it covers**

- *The remaining limit on the card.* The connector shows the limit of the user's EMI Network Card, where EMI means equated monthly instalment.
- *The state of the card.* Card status and card details are both available.
- *What Bajaj Finance offers and charges.* It answers questions about the company's products and charges.
- *Eligibility.* Questions on eligibility are answered as well.

**Actions that it does not take**

- *Paying a due amount.* The connector never makes payments.
- *Altering the account.* It never changes the user's account.
- *Applying for a product.* It never submits applications for the user.

A single conversation may meet both sides of that line. Someone can ask Claude about the charges and eligibility for a Bajaj Finance product and receive an answer, yet the connector will not file the application that might follow.

Its marketplace listing names 11 tools in alphabetical order: `customer_details`, `customer_relations`, `emi_card_details`, `loan_dues`, `loan_flexi`, `loan_summary`, `product_constraints`, `product_faq`, `product_info`, `product_master_list` and `show_emi_card`.